**When External Storage fails verification in the Claude API, what's in the error details? I want to parse them.**

The details object is `BetaStorageVerificationFailedErrorDetails`, and it has three members. `error_code` is `"storage_verification_failed"`. `failed_checks` is an array of `BetaExternalStorageFailedCheck` objects, one for each check that failed; each names the check (such as `versioning`) and includes a message on what failed and how to fix it. `field` is an optional string that may be null, naming the request field at fault. The API sends `field` when the refused request is a Workspace's create or update. These errors belong to the beta External Storage feature, for buckets in your own cloud account.